**Q: Quick syntax check before I commit. To get Claude to cite a retrieved passage from Go, is it `CitationsConfigParam{Enabled: true}`, and where does that struct even go?**

The value needs a helper. In the Anthropic Go SDK, the `Enabled` field of `anthropic.CitationsConfigParam` is set through `anthropic.Bool`, so the expression is `anthropic.CitationsConfigParam{Enabled: anthropic.Bool(true)}`.

The config belongs on the individual search result block, the content block that carries your retrieved text to the Claude API. Assign it to the `Citations` field of `anthropic.SearchResultBlockParam`:

```go
anthropic.ContentBlockParamUnion{OfSearchResult: &anthropic.SearchResultBlockParam{
    Source:    "https://docs.example.com/webhooks",
    Title:     "Webhooks",
    Content:   []anthropic.TextBlockParam{{Text: "Register a webhook URL on the Integrations page."}},
    Citations: anthropic.CitationsConfigParam{Enabled: anthropic.Bool(true)},
}}
```

Once the reply arrives, look for the cited text in the `Citations` field of each `TextBlock`.